**Q: Which Zoom bot type is lighter to run, and what is each one typically for?**

The RTMS bot is lighter. The Meeting SDK Bot (Linux) guide in the partner-built Zoom plugin (anthropics/knowledge-work-plugins) rates its resource usage as lower because it needs only a WebSocket. A Meeting SDK bot, which joins as a visible participant, has higher resource usage because it runs the full SDK.

The guide matches each type to different work. A Meeting SDK bot suits interactive bots, recording and moderation. An RTMS bot, which is an invisible read-only service, suits passive transcription and analytics. A service that only gathers meeting analytics fits the lighter option, while a moderation bot calls for the full SDK.